**`Login reached its time limit` and `Login expired` errors in Claude Code**

`Login reached its time limit` and `Login expired` are the errors that Claude Code model requests return once a stored claude.ai login has expired, can't be refreshed, and no other credential is saved. Requests keep failing this way until the user does one of two things: runs `/login` to sign in again, or switches to Claude Console billing instead of the claude.ai account.